**Q: Sonnet 5, 5.5, 5.6: which is cheapest for an agent that rereads the same long system prompt all day?**

Claude Sonnet 5.6 and Claude Sonnet 5.5 tie on rates, and both beat Claude Sonnet 5 when the repeated prefix is read from the prompt cache. Cache hits and refreshes cost $0.10 per MTok (million tokens) on Claude Sonnet 5.6 and 5.5, which is 0.05x base input. Claude Sonnet 5 charges $0.20 per MTok, the standard 0.1x.

The four remaining rates, in USD per MTok, are identical on all three models: $2 base input, $10 output, $2.50 for 5-minute cache writes and $4 for 1-hour cache writes. Reading 100 million cached tokens therefore costs $10 on Claude Sonnet 5.6 or 5.5 and $20 on Claude Sonnet 5.